A ticket lands in the queue of a museum audio-guide startup: "Get a Claude Console login so we can switch on Anthropic's enterprise safeguards." The startup's tour-script generator reaches Claude through Amazon Bedrock, and the developer who picked up the ticket is about to request the account.

The login wouldn't help with this job. For Enterprise Frontier Safeguards (EFS) on Amazon Bedrock, which is in beta, AWS handles both parts: getting access and setting it up. Neither happens in the Claude Console.

The ticket should be rewritten to point at AWS's setup guide, https://docs.aws.amazon.com/bedrock/latest/userguide/anthropic-efs-enterprise-data-controls.html. One step deserves its own line in the ticket: EFS is live only after the startup connects its own Amazon S3 bucket, whatever status Bedrock shows before then.